Regular expressions were the first plan at a laundromat chain: read Claude's description of what to press in the desktop machine-pricing program, extract the numbers, and move the pointer there.

The computer use tool (`computer_toolset_20260801`) on the Claude API makes that parsing unnecessary. A model such as `claude-opus-5-6` sends structured `tool_use` blocks. The `name` field holds the member tool, `toolset_name` is `"computer"`, and `input` holds the arguments. The application picks its handler from `name` and `toolset_name` together, then carries out the action with `input`. In Python, treating a block as a dictionary, with `click` and `enter_text` as the chain's own functions:

```python
handlers = {
    ("computer", "left_click"): click,
    ("computer", "type"): enter_text,
}
handlers[(block["toolset_name"], block["name"])](block["input"])
```

Those functions act on the chain's container or virtual machine. Claude has no direct connection to that environment.